Six weeks into an AI pilot, a validation engineer hears only "it's fine" from users, and the paperwork has been put off until the end. He wants better feedback and a cleaner record.

For Days 31–60, the "Prove" phase of its 90-day pilot roadmap, Anthropic's Enterprise AI Transformation Guide for Life Sciences advises two practices.

The first is structured feedback sessions. These capture three things: what users route around, what surprises them and what they would protect if the tool disappeared tomorrow.

The second is building the validation record as the pilot runs. That record consists of audit trails, review evidence and change documentation, and the guide says to collect them now rather than reconstruct them later. He therefore schedules the sessions and starts gathering those three kinds of evidence immediately.